**Q: Quick check on pypdf: passing 90 to `rotate` turns the page clockwise, correct?**

Correct. In the example from Anthropic's `pdf` skill in the anthropics/skills repository, `page.rotate(90)` rotates a page 90 degrees clockwise. The call is made on a page taken from a `PdfReader`, in this case the first one, `reader.pages[0]`. To save the result, the skill adds the rotated page to a `PdfWriter` with `add_page` and writes it to a new file, `rotated.pdf`. The example adds only that one page to the writer.

```python
from pypdf import PdfReader, PdfWriter

reader = PdfReader("input.pdf")
writer = PdfWriter()

page = reader.pages[0]
page.rotate(90)  # Rotate 90 degrees clockwise
writer.add_page(page)

with open("rotated.pdf", "wb") as output:
    writer.write(output)
```